Match recaps for an amateur football league are generated in a terminal, and the volunteer editor wants to read each one while it is being written so that she can spot a wrong angle early.

Streaming with the Claude API TypeScript SDK delivers the answer in increments. The text sits in events of type `content_block_delta` whose `event.delta.type` equals `"text_delta"`, and both checks are needed because other kinds of delta, such as `thinking_delta`, share that event type.

```typescript
const stream = client.messages.stream({
  model: "claude-opus-5-6",
  max_tokens: 64000,
  messages: [{ role: "user", content: "Recap Saturday's match" }],
});

for await (const event of stream) {
  if (
    event.type === "content_block_delta" &&
    event.delta.type === "text_delta"
  ) {
    process.stdout.write(event.delta.text);
  }
}
```

Each `event.delta.text` is the next piece of the reply. Passing the pieces to `process.stdout.write` in order prints the recap as Claude generates it.